**What Claude Tag does in a private channel**

Claude Tag in a private channel performs the same channel work it performs in a public one, restricted to the channel's members. That work includes threads that anyone in the group can correct or continue, use of the channel's history and its connected tools, untagged replies, and routines. All of these remain available when the channel is private. What changes is the audience: the people who can take part are the members of that private channel.